**Q: We got a request for a part we've never made, at a volume far above anything we've run, and our burden rate isn't set up yet. What will Claude for Manufacturing do with that?**

The quote-build skill has an instruction for each of those. For a new part with no comparable job, Claude is to say so and not produce a confident number from nothing. For a quantity far outside the plant's experience, it is to flag the extrapolation explicitly. In the skill's words, "A price at 50,000 derived from experience at 500 is not a quote."

For a required rate that was not supplied, Claude is to name the rate and the lines that it blocks. It must never invent the rate, and it produces no total and no unit price for the job by any other route.